The scientific lead of a small startup keeps discovering forks in the road only after the team has passed them. He wants the turning points laid out ahead of time.

Phase 6 of the Skill 9 Meta-Framework, in the scientific-problem-selection skill of Anthropic's Bio-Research plugin, is Decision Tree Planning (Skill 5) and takes about 2 days. He maps the project's decision tree, identifies the major branch points and sets criteria for each decision. He also establishes what the workflow calls a Level 1 / Level 2 rhythm and creates protocols for getting unstuck. The result is a Decision Tree Map of 1-2 pages.

He doesn't need to budget reading time by default: this phase has no major literature search, unless he identifies specific decision points that need technical information.